Keeping proportions intact is the goal when measured trade-study values are rescaled before weighting. Dividing against the best value does that. Where lower is better, as with mass, the score is `best ÷ value`; where higher is better, as with stiffness, it is `value ÷ best`. The table must state the method, and any alternative is applied only at the user's request and identified by name. This approach, called ratio normalization, is the default for measured criteria in the trade-study-report skill of Anthropic's Claude for Manufacturing plugin.